**`autoModeRules` (Claude Desktop on 3P)**

The `autoModeRules` key tunes the Auto mode safety classifier, which reviews Claude's actions and blocks risky ones. With it you tell the classifier what your organization trusts and add block and allow rules. Its value has the form of Claude Code's `autoMode` settings. The rules apply to tasks and to Code sessions, including Code sessions on an SSH host. A `claude` command that runs in a terminal or in a session's shell doesn't get them.